**Q: I've always understood that in Claude Code, when another session's inbox discards a message, the sender hears nothing about it. Is that still how it works?**

That describes versions before v2.1.238. On those, the sending session received no report when the recipient's inbox discarded a cross-session message, meaning a message Claude sent to another of your sessions on the same machine. From v2.1.238 on, the sender gets a line beginning `Cross-session message was dropped at the recipient session's inbox`, which names the recipient and includes the reason when the recipient gave one. If you are running a version older than v2.1.238, silence in the sending session doesn't show that the recipient's inbox kept the message.